**My teammate described his new Agent Skill as "helps with documents" so it gets picked up often. It passes its own tests. Why did review reject it?**

Most likely it failed coexistence, the check on whether adding a Skill degrades the other Skills already in use. A description that broad can steal triggers: queries meant for an existing, more specific Skill activate the new one instead. Tests of the Skill alone don't show this, which is why it's also evaluated alongside existing Skills. There are two remedies for a coexistence conflict. Narrow the descriptions so each Skill covers its own ground, or consolidate the overlapping Skills into one, provided evaluations confirm the merged Skill performs equivalently.